A policy researcher about to send a briefing deck wonders which flaws a careful look at the slide images should catch. The pptx skill in Anthropic's anthropics/skills GitHub repository gives Claude a visual QA checklist that, after text overflow, includes:

- overlapping elements
- citations or footers colliding with content above
- gaps under 0.3" or edge margins under 0.5"
- uneven gaps and inconsistently aligned columns
- low-contrast text or icons
- text boxes so narrow that they wrap excessively
- template decoration mispositioned after a replaced title wraps to two lines
- a word or number broken across lines, such as "26" on one line and "M" on the next
- leftover placeholder content

Titles at different heights and mismatched chart labels show up only across slides, so the skill says to compare slides of the same type with each other, not only each slide with itself.